A property management firm has an admin tool where staff paste a Slack channel's ID, like `C05HJKL6MNP`, to edit how Claude behaves there. The developer is deciding which identifier the backend should pass along for those edits.

The backend calls the Claude Tag API, a beta for Claude Enterprise organizations that manages Claude Tag (Claude as a teammate in Slack). A channel object in this API carries two kinds of ID:

```json
{
  "type": "slack_channel",
  "id": "slch_011CZkZmRt4vNq8sHbYw2KdX",
  "slack": {
    "workspace_id": "T01ABCD2EFG",
    "channel_id": "C05HJKL6MNP"
  }
}
```

This excerpt shows the API's `id` on top and Slack's IDs under `slack`. Changing Claude Tag settings takes the `slch_...` value, not Slack's channel ID. The tool can save `id` beside the Slack ID when a channel is set up, then translate what staff paste before sending a change.